Mei, a test engineer at a ticketing company, has written a small program on her laptop that returns canned replies. To make the team's Rust chatbot talk to it, she edits the API address in the code before each test run and changes it back afterwards.

That edit is unnecessary in the Rust client from the Model Context Protocol (MCP) tutorial "Build an MCP client". Setting the `ANTHROPIC_BASE_URL` environment variable overrides the Anthropic API endpoint, so the client can point at a local stand-in instead of the real API:

```rust
let base_url =
    std::env::var("ANTHROPIC_BASE_URL").unwrap_or_else(|_| ANTHROPIC_API_BASE.to_string());
```

Without the variable, `request_model` falls back to the `ANTHROPIC_API_BASE` constant. It trims trailing slashes from the base and appends `/v1/messages`, so Mei's stand-in must answer on that path. `request_model` still reads `ANTHROPIC_API_KEY` on every call, so that variable has to be set too.